**Q: Which of Anthropic's built-in Claude API tools run on my machine, and which run on theirs?**

They fall into three groups. Client-side means that Anthropic defines the tool and your application executes it; server-side means that it runs entirely on Anthropic infrastructure.

| Side | Anthropic-provided tools |
| --- | --- |
| Client | Bash, text editor, memory |
| Server | Code execution, web search, web fetch |
| Client or server | Computer use |

So shell commands, file edits and saved memory go through code that you operate, while sandboxed code runs and web lookups happen on Anthropic's side. Computer use is the only one of these tools listed on both sides: you can host its environment yourself or use an Anthropic-hosted one.